To pull session transcripts from Anthropic's Compliance API session endpoints, an Enterprise organization uses two things. The first is the Compliance Access Key that it already has, and the second is a scope, `read:compliance_user_data`. Anthropic gave this direction on the claude.com changelog, in the announcement that the endpoints are generally available for Cowork and Claude Code sessions and that the local session endpoints return Claude Science and Claude for Microsoft 365 transcripts in beta.